The backend of a travel-planning chat app streams Claude's replies and glues the text fragments together in a `StringBuilder`. That workaround yields the words, but the team also needs the tool calls, the reason the reply ended and the usage figures, and the string holds none of them.

In the Claude Java SDK, `MessageAccumulator` replaces this home-made joining. It takes the streaming events and builds the final message, including content, tool calls, stop reason and usage. Developers should use it instead of concatenating the deltas (the incremental pieces of a streamed response) themselves.

```java
MessageAccumulator accumulator = MessageAccumulator.create();
try (StreamResponse<RawMessageStreamEvent> streamResponse = client.messages().createStreaming(params)) {
    streamResponse.stream().peek(accumulator::accumulate).forEach(event -> {});
}
Message message = accumulator.message();
```

With `params` as the app's `MessageCreateParams`, the resulting `Message` carries everything the team was missing. The stream has to be read to its end first, because `message()` throws otherwise.